Seconds after a school district disconnects a lesson-planning app, the app's logs show failed requests for that district. Some carry one error and some another, and the on-call engineer suspects two separate bugs.

Both can come from the same event. The app uses Linked billing, the beta Claude Platform OAuth feature that bills Claude API requests to a customer's Claude organization. Once a connection ends, provided that the app still exists and no new connection has replaced the old one, requests billed to that customer are typically refused within about 10 seconds. The error is `user_profile_billing_not_authorized`. A request that presents the ended connection's access token can receive a `401 authentication_error` instead. The engineer should treat either error as a possible sign of an ended connection and check the district's profile on the User profiles page, where it reads **Unlinked** after such an ending.